A programming instructor runs a course on APIs and sets up a separate Postman workspace for each new group of students. Before the term begins, she checks what Claude could do with workspaces if she connected it to Postman.

The Postman connector's listing in the Claude marketplace names two tools for Postman workspaces: createWorkspace and updateWorkspace. The first fits her need to make a workspace for a new group, and the second fits changing one that already exists. This is the shortest group in the listed tools. Collections and environments each have five tools, and folders, requests and responses each have four, including delete and get tools. For workspaces, the listing shows only the create and update pair, so those are the two the instructor can plan around.